**Q: Am I right that approving a connector request through the Claude platform API turns the connector on for the organization and clears everyone who was waiting, all in one call?**

That's right. In the beta Connector Requests API, the Approve Connector Request endpoint acts on the organization's Connector Request for one directory connector and does two things. It enables the connector for the organization, and it approves every member waiting on it.

```
POST /v1/organizations/connector_requests/{directory_connector_id}/approve
```

The path names the directory connector through `directory_connector_id`, not an individual member. If several members are waiting on the same connector, one approve call covers all of them.